**Someone told me the 80% figure for faster incident handling at Ramp was an early estimate and an upper bound. True?**

That's accurate. Anthropic's customer story on Ramp says early observations suggested that connecting Claude Code to Ramp's observability stack could reduce initial incident triage time by up to 80%. The words "early," "could" and "up to" all qualify the number. The integration uses Model Context Protocol (MCP) servers, through which Claude Code aggregates logs, error reports and system metrics during an incident, with Datadog and Sentry named as parts of the stack. The stated reason for the gain is that on-call engineers can quickly understand complex system issues without manually piecing together data from multiple sources.